Asking a question while a task is running carries a risk: the question could misdirect the task. The redesigned Claude Code desktop app, released in April 2026, handles this with a branched conversation that draws on the main thread's context while contributing nothing back to that thread. Pressing ⌘ + ; or Ctrl + ; opens one, and Anthropic calls the feature a side chat.